**One codebase, several Claude generations: which `thinking` shape goes where?**

*We route Claude API requests to both recent and older models. Can a single thinking config serve them all?*

Branch by model. Fable, Mythos 5/5.1/5.2, Opus 4.6+ and Sonnet 4.6+ should get the adaptive form, written in the Python SDK as:

```python
thinking={"type": "adaptive"}
```

Models older than those take the budgeted form instead, `thinking: {type: "enabled", budget_tokens: N}`, where `N` is the token budget you choose.

Getting the branch wrong fails outright on some models: Claude Opus 5.6, Claude Sonnet 5.6 and Claude Opus 5.5 accept only adaptive, and they return a 400 for `budget_tokens` or `disabled`. On Opus 5+ and Sonnet 5+, omitting `thinking` altogether also gives adaptive thinking.